`retired_keys` and `retired_buckets` are fields in a project's data controls, retrieved through the beta data controls API on the Claude API. They list old keys and buckets for Enterprise Frontier Safeguards (EFS), in beta on Google Cloud's Agent Platform. A key or bucket moves there only after EFS stops using it for new data. The `expires_at` time listed there tells the customer how long to keep it working in Google Cloud.